An MCP (Model Context Protocol) server added to Claude Code at local scope, the default, belongs to the project where `claude mcp add` ran. That means the repository root, or the exact directory when it wasn't a git repository. Two fixes make the server available elsewhere: repeat the add from the project you're now in, or use user scope, which has no project tie:

```bash
claude mcp add --scope user --transport http claude-code-docs https://code.claude.com/docs/mcp
```

Adding from the wrong project is a common reason `/mcp` shows `No MCP servers`.